**Claude Tag's read-only level for repositories**

Claude Tag gained a read-only level for github.com repositories in the Claude Code 2.1.341 release notes of December 9, 2026. The level is found in admin settings. When a repository is set to it, Claude can read that repository from Slack, but it can't push to it or comment on it.